**Q: My understanding is that Harmonic's saved searches in Claude cover companies and people but leave out investors. Correct?**

That is mistaken, because investors are covered too. The Harmonic listing in the Claude marketplace gives access to saved searches through `list_saved_searches` and a pair of tools for each of three types:

- Companies: `get_saved_search_companies_results` and `get_saved_search_companies_net_new`
- People: `get_saved_search_people_results` and `get_saved_search_people_net_new`
- Investors: `get_saved_search_investors_results` and `get_saved_search_investors_net_new`

Every pair follows the same pattern, with one tool ending in `_results` and the other in `_net_new`. Counting `list_saved_searches`, Harmonic offers seven saved-search tools in Claude.